# How to prepare a Docker Compose MCP tunnel that uses AWS IAM

This procedure sets up programmatic access for an MCP tunnel on Claude Platform (research preview). Programmatic access means that the tunnel stack, running in your network, authenticates to the Tunnels API through Workload Identity Federation. Here the stack presents tokens from AWS IAM, and the tunnel lives in a workspace that is not the organization's default. You need the admin role and permission to manage federation rules.

1. **Register the issuer.** Open `platform.claude.com/keys/workload-identity` in the Claude Console. If your organization has no OIDC issuer for this identity provider, register one on the **Issuers** tab.
2. **Pick the rule.** While creating the tunnel, turn on **Set up programmatic access**. In the **Federation rule** picker, choose a rule that carries the `workspace:manage_tunnels` scope. When none exists, **Create federation rule** builds one without leaving the flow.
3. **Add the service account.** The Tunnels API authorizes a request by looking at the workspace memberships of the rule's service account, so add that account to the tunnel's workspace.
4. **Find the rule ID.** The tunnel does not store it. Copy the `fdrl_...` value from the **Rules** tab of the Workload identity page, where organization-level rules are listed.
5. **Pass the workspace ID at deploy time.** A non-default workspace requires it, and Compose takes it under this name:

```
ANTHROPIC_WORKSPACE_ID=<your workspace ID>
```

A Helm deployment sets `api.wif.workspaceId` for the same purpose. A Kubernetes cluster, Google Cloud and GitHub Actions are other examples of identity providers that the stack can present tokens from.